Before his team installs any add-on for Claude, Manuel Alexander, an operations lead at a public relations agency, records what it exposes in an internal inventory. An account manager has asked for a social media data plugin, and Manuel needs the count and exact names of its tools.

The plugin is LunarCrush, and its Claude marketplace listing shows eleven tools:

- List
- Cryptocurrencies
- Stocks
- Topic
- Creator
- Post
- Topic_Time_Series
- Topic_Posts
- Search
- Fetch
- Authentication

Manuel copies the names as written, keeping the underscores in Topic_Time_Series and Topic_Posts. He notes that three names begin with "Topic" (Topic, Topic_Time_Series and Topic_Posts) and are separate entries, and that Post is a different entry from Topic_Posts. Cryptocurrencies and Stocks share their names with two of the subjects that LunarCrush says it covers, alongside companies and brands.